CLAUDE.md is the prerequisite for running parallel Claude Code sessions, because all of the sessions read that file. A parallel session is another full Claude Code instance working a separate task in its own Git worktree. A feedback loop helps as well: when a session can verify its own work, it needs less supervision from the engineer.